To find out which prospects a small business should pursue, Claude starts from the records of who already pays and presents the resulting profile for the owner to check. The owner contributes corrections that the data may not show. In one worked example, after Claude ranks QuickBooks customers by value and compares quartiles, the owner replies, "Yes — but over 15 buildings they go to the big regional firms." Correcting the profile is the owner's role, and inventing it is not. This division of labor comes from the lead-finder skill in Anthropic's Small Business plugin.